Resetting a sampling parameter to its default cures a rejection on some Claude models and not on others. With API version `2023-06-01`, the reset works for Claude Haiku 5.5, Sonnet 5, Sonnet 5.5 and Sonnet 5.6, which object only to non-default values of `temperature`, `top_p` or `top_k`. The field has to be removed entirely for models that answer its presence with a 400 regardless of value, namely Claude Opus 4.7 and later. Removal is also required for any model when the request uses API version `2026-10-21`.